A hotel-booking company runs its chat assistant on Claude Platform on AWS and plans an internal admin panel. The wish list has a staff directory, an invite button, key management, a rate-limit view, a workspace list and a spending chart.

Only part of that can be built on the Admin API, Anthropic's organization-management API. On Claude Platform on AWS, four groups of endpoints work: workspaces, external keys for CMEK (customer-managed encryption keys), telemetry destinations, and usage and cost analytics. Members, workspace members, invites, API keys, rate-limit reports and the legacy usage and cost reports are unavailable there.

The workspace list is therefore possible. So is the spending chart, using the beta `GET /v1/organizations/analytics/cost` endpoint in place of the legacy `cost_report`. The directory, invite button, key management and rate-limit view have no endpoint on this platform.